**Q: Does openshell-policy reuse the poller from the `openshell` quickstart? My understanding is that it hooks in and doesn't replace it. And how much code would we be taking on?**

Your understanding is right. The `openshell-policy` quickstart in anthropics/claude-quickstarts plugs into `../openshell/on-work.sh` through that script's policy hook, `ON_WORK_HOOK`. The poller, the sandbox lifecycle and the token handling therefore remain those of the `openshell` quickstart. What you would own on adopting it is about 3,900 lines of Python in `src/agentpolicy/`, an 80-line hook, and the policy files. `ARCHITECTURE.md` explains the design and trust boundaries, and `ISSUES.md` lists the OpenShell issues found while building it.